A bike-share operator's head of IT wants the log dashboard to show whenever a teammate records that a recommended setting is not in place and the risk is accepted. The developer assigned to it budgets a week for new plumbing, then remembers that a job already copies every entry from Anthropic's Compliance API Activity Feed.

New plumbing is probably unnecessary. Those recorded statements are attestations, and changes to them appear in the feed as Security posture activities of type `org_security_control_attestation_updated`. An integration that reads the whole feed already receives them. The exception is a request whose `activity_types[]` filter leaves them out, so the developer should inspect the calls to `GET /v1/compliance/activities` for one.

Two checks remain: the handler passes through unrecognized `type` and field values, and the job gains a 4-hour re-read on each run plus a daily 15-day re-read for late activities.